A security reviewer at a mid-sized software company is reading a teammate's bot code and asks whether the saved reply address on a session is enough proof that the bot started that session.

The setup notes (skill.md) for the Linear × Claude Managed Agents bridge in anthropics/claude-quickstarts (`managed-agents/linear`) say it is not. Session `metadata` tells the bridge where to reply, but anyone holding credentials for the same Anthropic workspace can start a session on the same agent and fill in `linear_session_id` and `linear_org_id` with values they chose. A handler that believed those keys would post that person's text into a Linear issue using the bridge's own token.

Comparing `session.agent.id` and `session.environment_id` is useful as a first filter only, since agent IDs are not secrets. The quickstart therefore signs each route and verifies the signature before posting.